Routes on a Claude Enterprise MCP tunnel are capped at 100. No route is exempt from the count, and a route for an OAuth authorization server uses a place like any other. Going past the cap affects more than the extra routes: above 100, the tunnel stack's tunnel client can't connect, and none of its routes work.